**If we get AI for Science credits, can my students spend them chatting with Claude in the browser?**

They can't. Credits awarded through Anthropic's AI for Science Program are for API use only, and they do not apply to the Claude web app. They cover Claude's standard model suite, called through the API. For example, a script that sends gene annotations or paper abstracts to Claude via the API can draw on the credits, while a student typing questions into the Claude web app cannot. Plan your application around work that runs through the API.